`host.mobile_simulator.action` is the telemetry event that records simulator tool actions in Claude Desktop. It is one of the OpenTelemetry events that Claude Code administrators can query when they write security detection rules. The event has four key attributes: `sdk_host.action`, `sdk_host.device_id`, `sdk_host.url`, and `sdk_host.success`. All four share the `sdk_host.` prefix.